Marco, an Owner, puts two people in charge of Claude's setup in #sales-enablement. One gets going right away, while the other is listed as **Not in effect**.

The difference is their access level. Claude Tag channel managers (Enterprise plan) depend on a custom role, which works only on the **Custom roles** level. When an Owner adds a member who is on the User or Claude Code user level, that member moves to **Custom roles** in the same step; if they already hold other custom roles, the Owner confirms the move first. Marco's first manager was a User, so the move happened.

A member on any other level shows **Not in effect** until their level is changed on the Members page, so Marco changes it there. If an identity provider manages access levels, that page can't change them, and a group mapping is needed instead.